While documenting his team's integration, a backend engineer named Tomasz reaches a column labeled "return type." He knows that the code looks up a credential store for their agents by ID, but he cannot say what kind of object comes back, and he does not want to write "some JSON."

The call in question is the Claude API's beta Retrieve a Vault endpoint, `GET /v1/vaults/{vault_id}`. What it returns is a `BetaManagedAgentsVault` object. That type describes a vault in Claude Managed Agents, meaning a store of credentials that agents use during sessions.

Tomasz can write `BetaManagedAgentsVault` in his table. In Anthropic's example 200 response the object identifies itself with `"type": "vault"`, and it also carries fields such as `id` and `display_name`.